# Decision guide: which Claude Code 2.1.327 setting applies to you

Claude Code 2.1.327, a release of Anthropic's terminal coding tool, introduced or affected four names that users and administrators may need to choose among. Each question below leads to one of them.

**Do you object to shell start-up files running before you approve a command?**
To speed up the first Bash command of a session, this version may run those files ahead of approval, even when the command ends up refused. If that is unwanted, set `CLAUDE_CODE_DISABLE_SHELL_HEAD_START=1`. Otherwise leave it unset and keep the faster first command.

**Do you want the renderer that is not fullscreen?**
Type `/tui classic`, the name that this release gave the non-fullscreen renderer. If you are used to `/tui default`, it still works.

**Does your Claude apps gateway set `admin.billing_group_tag`?**
If it does, a session's billing group can be named with the `attributionProject` setting. Support for the setting was added for gateways that set that tag.

**Do your managed settings set `CLAUDE_CODE_GATEWAY_HINT_HEADERS=1`?**
If so, expect one more gateway hint header, `x-claude-code-managed-settings-checksum`. It is sent wherever managed settings set the variable, and that includes places where they already did so before 2.1.327. If you want the header and the variable is not yet set, managed settings are where to set it.